Dreaming is a scheduled process in Claude Managed Agents that reviews agent sessions and memory stores, extracts patterns, and curates memories so that agents improve over time. It refines memory between sessions by reading the persistent session logs, which allows improvement based on recurring mistakes and user preferences. Dreaming and Memory are both features that come with Managed Agents, and both make use of session durability, meaning that the events of each run are preserved in a log.